To shorten downtime, a developer at a language-exchange app considers launching every Helm command at once while putting an old release of self-hosted Claude Managed Agents back on Kubernetes. The dispatcher, sandbox pods and servers are already stopped.

The charts go in sequence instead. The server chart comes first, run from the top directory of the old release's archive:

```bash
helm upgrade cma-server kubernetes/server/chart --namespace cma-server -f cma-server-values.yaml --wait
```

With autoscaling in use, this usual `helm upgrade` doesn't start servers that were stopped, and separate steps for autoscaled servers are needed to start them.

The sandbox chart waits until Helm has succeeded with the server chart. It is deployed once per environment, each time with that environment's own Helm release name, namespace and sandbox values file:

```bash
helm upgrade cma kubernetes/chart --namespace cma -f cma-values.yaml --wait
```